**Reviewing any use of AI in a launch**

Recommendations, predictions, generative content, automated scoring or classification, AI features inside a vendor's product, and models either licensed from third parties or built in-house all count as AI for launch review purposes. Once one is present, the reviewer confirms the use case is registered, the AI impact assessment is complete and the vendor's AI terms were reviewed. Because AI rules are still evolving and differ substantially across regions and sectors, the regimes for the affected users and use case need research. A launch with no detected AI component skips this. Anthropic's product-legal plugin calls it the AI governance category of its Eight-Category Launch Review Framework.